**Customer use** takes priority in the Verification Portal whenever one organization does both jobs, serving your own team and serving people outside your business. This rule applies when getting Enterprise Frontier Safeguards (EFS), which is in beta on Claude Platform. The portal can then give you a second organization classed as **Internal use**, either by creating it or by linking one you already have. In both cases the two organizations become linked, and that link can't be undone. The last step is yours: move the internal traffic into the **Internal use** organization.